**`--raw-output` paired with `--transform id`**

`--raw-output` (short form `-r`) prints string results from the `ant` CLI without their JSON quotes, the way `jq -r` does. Combined with `--transform id`, a GJSON path that selects the `id` field, it reduces a Claude API create response to a bare identifier. This example creates an agent, a beta resource:

```bash
AGENT_ID=$(ant beta:agents create \
  --name "My Agent" \
  --model '{id: claude-opus-5-6}' \
  --transform id --raw-output)
```

`--format raw` is a separate option: it prints the response body's raw JSON bytes.